A freelance developer is adding live video to a tutoring app that runs on both iPhone and Android from one codebase. Several things break in the same week, and she wants one checklist sorted by symptom.

The Zoom plugin for Claude, a partner-built plugin in Anthropic's knowledge-work-plugins GitHub repository, has one. The plugin helps plan, build and debug Zoom integrations, and its Video SDK skill includes a troubleshooting guide for Flutter apps at `partner-built/zoom-plugin/skills/video-sdk/flutter/troubleshooting/common-issues.md`.

The guide covers seven problem areas: joins that fail or stall, SDK initialization failures, inconsistently handled event callbacks, inconsistent media controls, platform-specific issues, the Android compile error `ZoomVideoSDKDelegate not found`, and ADB connection issues with a physical device. Each area has its own heading, so she can go from a symptom straight to its checks.